# The layers of plugin access in Claude Enterprise

An organization-owned plugin sits in a marketplace, and the marketplace has a default installation setting for its plugins. The Plugins API, available to Claude Enterprise organizations through an Enterprise Admin API key, lets an administrator add two kinds of setting on the plugin itself: one for the `organization` target and one for each group.

Every setting carries a single value, `installation_preference`, chosen from `required`, `auto_install`, `available` and `not_available`. It is written with `POST /v1/organizations/plugins/{plugin_id}/installation_settings/{target}` under the `write:plugins` scope. The body must contain that field and takes no other. The request creates the setting if the target has none, changes it otherwise, and returns the result. Sending the value that is already stored has no effect.

The organization layer can be empty. While a plugin inherits the marketplace default, it holds no organization-wide setting at all. Writing one ends the inheritance even if the chosen value equals the default: `organization_installation_preference_inherited` turns `false`, and later edits to the default pass the plugin by. Removing the organization-wide setting restores inheritance and leaves group settings in place.

The stored layers are read with `GET /v1/organizations/plugins/{plugin_id}/installation_settings` (`read:plugins`). Results run from newest `created_at` to oldest and can be narrowed with `target_type`, either `organization` or `rbac_group`. The Python SDK pages automatically:

```python
for setting in client.organization.plugins.installation_settings.list(plugin_id):
    print(f"{setting.plugin_id}: {setting.installation_preference}")
```

Field spelling depends on the SDK language. Java and PHP use `installationPreference` and `organizationInstallationPreferenceInherited`. C# and Go capitalize the first letter: `InstallationPreference` and `OrganizationInstallationPreferenceInherited`.